**Q: If I hook Linkly up to Claude, what can I actually get done? I'm new to this and want to know whether it only shortens URLs.**

It does more than shorten URLs. Linkly is a link-management and analytics platform, and connecting it to Claude opens five kinds of work. You can create branded short links, look up and search the links you have, read click analytics, manage custom domains, and configure click webhooks. All of these actions take place within your authenticated Linkly workspace, meaning the workspace that you have signed in to. Creating short links is therefore only one of the five capabilities that the Claude marketplace listing for Linkly describes.